Detecting misuse across highly capable models while keeping the privacy of zero data retention is the aim of one Anthropic offering for Claude Code customers. Under it, an organization can use its own keys to encrypt data and hold that data in its own controlled storage for a limited time. As of Anthropic's November 23, 2026 guide to securing coding agents, it was rolling out in phases under the name Enterprise Frontier Safeguards.